**Custom tool results get truncated silently**

Custom tool results are subject to truncation on a self-hosted Claude Managed Agents server: when the text is long, it's cut, and no warning tells you so. Design each custom tool to send back only what the agent needs. A tool that looks up an order, for example, should return the few relevant fields instead of the customer's entire order history.